Whichever MCP server handles the retry of an ephemeral tool call, meaning a call to a tool that keeps no server-side state, can work from that request alone. Model Context Protocol proposal SEP-2322 (Multi Round-Trip Requests, created 2026-02-03) makes the original call and the retry fully independent of each other. To uphold that separation, the client MUST NOT reuse the identifier from the first message: the retry needs a new JSON-RPC `id`, as in `tools/call (id: 1)` followed by `tools/call (id: 2, inputResponses, requestState)`.